**`API_TIMEOUT_MS`**

`API_TIMEOUT_MS` is an environment variable that the Claude Code CLI subprocess reads when it runs under the TypeScript Agent SDK. It sets, in milliseconds, how long each API request attempt may wait for response headers. The default is `600000`, and the value covers the main loop and all subagents. Once the headers have arrived, the variable places no limit on how long a streaming response continues.

```typescript
import { query } from "@anthropic-ai/claude-agent-sdk";

const result = query({
  prompt: "Analyze this code",
  options: { env: { ...process.env, API_TIMEOUT_MS: "120000" } },
});
```